**Q: My date range falls inside the past month, so I figured I could put `fromDate` and `toDate` next to `dateType=Last%2030%20days` in my TRES Finance ledger URL. That's fine, right?**

No, that combination breaks a rule in the tres-ledger-link skill of the TRES Finance plugin for Claude Code. Explicit `fromDate` and `toDate` values must be paired with `dateType=Custom%20date`, or `dateType` must be left out. They never go with `Last%2030%20days` or with `All%20time`. In the all-time case, the skill notes that the two dates are ignored.

A valid range for April 2026, with dates in `YYYY-MM-DD` format, reads:

```
https://<subdomain>.tres.finance/ledger?fromDate=2026-04-01&toDate=2026-04-30&dateType=Custom%20date
```